**Q: We take payments through Square, not Stripe. Am I right that the review-reputation skill in Anthropic's Small Business plugin handles our disputes the same way?**

That's right. The skill fetches Square disputes for the reporting window from the disputes endpoint through `make_api_request`, and it gives them the same treatment as Stripe's. Part of the Stripe treatment concerns deadlines. On a Stripe dispute, the skill treats the `evidence_details.due_by` field as a deadline, and it tells Claude to surface any open one in the report's "do these three things" list. Because the review-reputation skill specifies the same treatment for Square, that handling extends to Square disputes as well.